A startup founder likes the idea of tailoring Claude to each job at her company but doesn't want to begin from a blank file. She asks whether there are working examples. When Anthropic added plugin support to Cowork, it open-sourced 11 plugins built and used by its own team, offered as a way to get started. A plugin is a bundle of skills, connectors, slash commands, and sub-agents. The 11 are:

1. Productivity
2. Enterprise search
3. Plugin Create/Customize
4. Sales
5. Finance
6. Data
7. Legal
8. Marketing
9. Customer support
10. Product management
11. Biology research

The founder can start with this collection, customize the plugins that match her company's roles, or build something entirely new.